A contractor named Devesh is building a Zoom meeting recorder for a bank's Windows machines, which reach the internet through a proxy. He needs a reliable signal that the Zoom SDK has finished detecting the proxy before he logs in.

The Zoom plugin in Anthropic's knowledge-work-plugins repository shows the pattern for the Windows Meeting SDK. The app includes `network_connection_handler_interface.h`, subclasses `INetworkConnectionHandler`, and overrides three callbacks:

```cpp
#include <network_connection_handler_interface.h>

class MyNetworkHandler : public INetworkConnectionHandler {
public:
    void onProxyDetectComplete() override {
        // NOW safe to proceed with authentication
        g_proxyDetected = true;
    }

    void onProxySettingNotification(IProxySettingHandler* handler) override {
        // Handle proxy settings if needed
    }

    void onSSLCertVerifyNotification(ISSLCertVerificationHandler* handler) override {
        // Handle SSL cert verification if needed
    }
};
```

The signal Devesh wants is `onProxyDetectComplete()`. Once it has fired, it is safe to proceed with authentication, and the `g_proxyDetected` flag records that moment. This handler is only needed behind a corporate proxy or for SSL certificate handling; most apps can skip it.